Readings from home gas meters reach a utility company's app as customer snapshots, and the backend developer has been running each one through a separate character-recognition library before passing the extracted digits to Claude as text. The library stumbles on glare, and Claude never sees the picture itself.

That extra step can go, because Claude reads both text and images in Messages API requests. One user message can carry the photo together with a written question about it. In the Python SDK, with `claude-opus-5-6`:

```python
import anthropic

message = anthropic.Anthropic().messages.create(
    model="claude-opus-5-6",
    max_tokens=1024,
    messages=[
        {
            "role": "user",
            "content": [
                {
                    "type": "image",
                    "source": {"type": "url", "url": "https://example.com/meter.jpg"},
                },
                {"type": "text", "text": "What number does this meter show?"},
            ],
        }
    ],
)
print(message)
```

The photo has to be one of the supported media types: `image/jpeg`, `image/png`, `image/gif`, or `image/webp`.